**So I can just tell Claude something like "create an exploratory session for auth regression" and the TestDino sessions skill is meant for that?**

Yes, that wording is one of the skill's own examples. The testdino-sessions skill in the TestDino plugin lists four good requests for working with exploratory testing sessions:

- "list exploratory sessions in a project"
- "create an exploratory session for auth regression"
- "assign a session to alice@example.com"
- "update session state to under review"

Together they cover listing sessions, creating one, assigning one to a person by email address, and changing a session's state. The tools the skill covers are `list_sessions`, `get_session`, `create_session` and `update_session`.